Brendan MacLean, principal developer of the Skyline protein analysis software at the University of Washington's MacCoss Lab, tells developers working on legacy codebases to invest in building a skill library. Skills are an open format for giving agents capabilities and expertise. His advice is to use them to encode domain knowledge in a form that any Claude instance can load. The recommendation comes from 17 years of onboarding developers and more than a year of applying the same method to Claude Code.